An engineer writing a drone fleet dispatcher in Rust searches the Claude SDK for something that will run the battery-check function automatically whenever Claude asks for it, and the search turns up nothing.

The helper being sought is the tool runner, a beta feature that runs tools when Claude calls them, handles the request/response cycle and manages conversation state. The Rust SDK doesn't have a tool runner. It is available in the Python, TypeScript, C#, Go, Java, PHP and Ruby SDKs.

Rust developers use the manual tool-use loop instead. The dispatcher's own code handles tool calls, tool results and conversation management: it checks whether Claude requested a tool, runs the function, sends the result back, and repeats until Claude replies without a tool use. The manual loop is also the recommended approach for human-in-the-loop approval, custom logging or conditional execution.